An engineer at a music-licensing catalog has an access-change form open, with a blank field asking which service identities should be let through the company's Google Cloud network boundary. Her plan was to run setup, see what failed, and copy names out of the errors.

There is no need for trial and error. The boundary is a VPC Service Controls perimeter, and the company is setting up Enterprise Frontier Safeguards (EFS, in beta) on Claude Models on Google Cloud (Google managed). The perimeter must allow the EFS service accounts, which are listed in `cms-setup/accounts.tf` in the EFS Terraform module. They also appear in the commands that link a Google Cloud project and in the commands that give access to the encryption key. Because VPC Service Controls can block EFS setup, she should talk to the company's Anthropic account team first.